**New to this. When I add files to a project in Claude Desktop on Claude for Government, do they get uploaded and indexed somewhere?**

They stay on your local disk. The project itself, with any instructions, links, and folder references you add, is stored in the application data directory on your own device. Claude for Government has no service-side project store, and your files are neither vectorized nor indexed. When Claude needs something from a file, it reads the file directly from disk with its file tools at that moment.

What Claude reads is then treated like the rest of the conversation. It goes through the Claude for Government service to the model endpoint as part of an inference request, and that request is not retained.